**A pass that checked nothing**

Suppose your test suite calls the Claude API with easy prompts and `claude-haiku-5-5` never produces a thinking block. The suite passes, yet nothing was verified. The same holds if your code deletes all thinking before sending, if the chosen model has no preserved thinking, or if the `thinking-binding-controls-2026-08-01` beta header was omitted and the model might pass failing blocks without raising an error. Even a meaningful pass covers just the blocks examined in the sessions you actually ran. Such a pass is a clean run: no error, and no `input_transformations` entry with the reason `prefix_binding_mismatch`.